`Claude Code couldn't restart. Start Claude Code again.` is the short form of Claude Code's failed-restart message. It appears when Claude Code was restarting itself, couldn't start the new process, and had no conversation to reopen, for example because `/tui` was your first input in a new session. The fix is a single command in your shell:

```bash
claude
```